**Q: I thought any JSON Schema string format worked in MCP elicitation forms. Isn't `format` just a free string?**

It's a closed list. In MCP specification 2026-07-28, elicitation forms (the forms a server requests with `elicitation/create` to gather user input) describe text fields with `StringSchema`, and its `format` field is typed as:

```ts
format?: "uri" | "email" | "date" | "date-time";
```

Those four values, `"uri"`, `"email"`, `"date"` and `"date-time"`, are the only ones defined. The form's schema is a restricted subset of JSON Schema, so other formats you may know from the full standard are not part of this type. Since `format` is optional, you can omit it when none of the four describes your field.